**`save_db` and `load_db`: persistence in `VectorDB`**

`save_db` and `load_db` persist the Python `VectorDB` class, the embedding store in the Claude Cookbook guide "Text to SQL with Claude" (September 23, 2024). `save_db` pickles the embeddings, the metadata and the query cache, which is serialized to JSON first, to `self.db_path`. That path defaults to `./data/vector_db.pkl`. The constructor calls `load_db`, which reads the file if it exists and otherwise sets the embeddings, metadata and cache to empty values.

```python
def save_db(self):
    with open(self.db_path, "wb") as file:
        pickle.dump(
            {
                "embeddings": self.embeddings,
                "metadata": self.metadata,
                "query_cache": json.dumps(self.query_cache),
            },
            file,
        )
```